An office manager at a dental supply distributor retypes the same order details into three systems every week and has never written code. She asks whether automation tools are meant for people like her. Zapier was built on that idea: for more than ten years it has let non-technical users set up automation workflows for repetitive tasks. In Anthropic's case study on Zapier and Claude Enterprise, Reid Robinson, Zapier's Lead Product Manager of AI, said the company at its core is about "enabling non-technical people to build things they didn't think possible." The case study says this history of opening technology to non-specialists put Zapier in a position to adopt generative AI both internally and for its customers.